**The `vault_ids` parameter in Claude Managed Agents**

`vault_ids` is the parameter that attaches vaults to a session in Claude Managed Agents (beta). A vault stores credentials that Anthropic manages on the developer's behalf: MCP credentials, which are either OAuth with auto-refresh or static bearer tokens, and `environment_variable` credentials. The attachment is made at the vault level, so the parameter identifies vaults, the containers in which individual credentials are stored.